Anthropic's coordinated vulnerability disclosure dashboard is a running count of the vulnerabilities that Anthropic has found with Claude and reported to open-source maintainers. Alongside the count, the dashboard includes identifier records and a disclosure ledger. It carries the date May 22, 2026 in the claude.com collection of Claude cybersecurity articles.